**Q: I'm a Claude Tag admin adding a skill to just one Slack channel, but it isn't in the dialog's list. It's definitely in our org's library. What am I missing?**

On the workspace's or channel's page, you click **Add** under **Claude's access**, select **Plugin** or **Skill**, pick the item, and click **Add**. That dialog lists what is already on the **Skills and plugins** tab, not your whole library.

To reach the rest, type the name into the search box and check under **More from your organization's library**. That search is open to an Owner, and to a Claude Tag admin whose custom role has **Libraries** set to **Can view** or **Can manage**. If nothing shows up, check your role's **Libraries** setting.